**CA fingerprints: one for each install**

CA fingerprints are the values that an Owner compares with **Certificates** on a Claude Enterprise MCP tunnel's page after a setup token is revoked. Print one from each install of the tunnel, without skipping installs that are stopped or that share a cluster or host with another.

- **Helm:** use that install's own name and cluster context.
- **Docker Compose:** work from that install's own deployment directory.

A host that was added beside a running install uses the certificate authority (CA) of its first host. The CA of a forward proxy isn't expected in the tunnel's list.